Before training two junior purchasing clerks, a supply chain lead wants one checklist of the kinds of obligation a plant can put on a supplier as a condition of shipping a part.

The supplier-quote-request skill of the Claude for Manufacturing plugin keeps such a list in its reference file `quality-clauses.md`. It calls these obligations quality clauses and names nine of them:

1. Certification
2. Material certification
3. First article inspection
4. PPAP submission, where PPAP is the automotive production-part approval package
5. Certificate of conformance
6. Right of access
7. Change notification
8. Record retention
9. Lot traceability

The file pairs each clause with what it obliges the supplier to do. It treats the clauses as part of the price, which is why it places them in the quote request rather than in the later purchase order.